**Should I always pick the most capable Claude model for investment memos?**

No, begin with your default model. If the memo falls short, raise the effort level first. Switch to a more capable model only if the result still falls short after that.

Quick jobs such as brainstorming or simple formatting follow the same order in the opposite direction. Lower the effort level first, then try a less capable model if you still want faster answers. In both cases, effort is the first setting to adjust and the model is the second. You change both in Claude's model menu, next to the send button.